Before an installation command for a local server runs, the user should have seen that command in full and explicitly agreed to it. This pairing of explicit consent with complete command transparency is a best practice for Model Context Protocol (MCP) clients, and it applies to any local MCP server installation command. It was established by SEP-1024, a proposal dated 2025-07-22 that is now preserved as a historical record and does not reflect later protocol changes.